# Worked example: IAM actions for a nightly batch job on Claude Platform on AWS

A team runs a nightly job on Claude Platform on AWS. The job counts tokens for a sample prompt, submits a message batch, checks on it, downloads the results and then deletes the batch. Every API route on this platform is authorized by an AWS IAM action with the prefix `aws-external-anthropic`, and the resource type is `workspace`. The permission list can therefore be derived one call at a time.

1. **Counting tokens.** The call is `POST /v1/messages/count_tokens`, which needs `CountTokens`.
2. **Submitting.** `POST /v1/messages/batches` needs `CreateBatchInference`.
3. **Checking status.** `GET /v1/messages/batches/{id}` needs `GetBatchInference`.
4. **Downloading results.** `GET /v1/messages/batches/{id}/results` adds nothing new, since `GetBatchInference` covers results along with metadata.
5. **Cleaning up.** `DELETE /v1/messages/batches/{id}` needs `DeleteBatchInference`.

The job's actions, with their prefix:

```text
aws-external-anthropic:CountTokens
aws-external-anthropic:CreateBatchInference
aws-external-anthropic:GetBatchInference
aws-external-anthropic:DeleteBatchInference
```

Several neighbouring actions stay off the list. `CreateInference` authorizes `POST /v1/messages`, which this job never calls. `ListBatchInferences` (`GET /v1/messages/batches`) would matter if the job enumerated batches, and `CancelBatchInference` (`POST /v1/messages/batches/{id}/cancel`) if it had to abort one. Looking up models would call for `ListModels` on `GET /v1/models` or `GetModel` on `GET /v1/models/{id}`.

The team also wants to know who else can read the output. Three managed policies, `AnthropicReadOnlyAccess`, `AnthropicInferenceAccess` and `AnthropicLimitedAccess`, contain `Get*` wildcards that include `GetBatchInference`. A colleague holding any of them is granted batch result downloads as well as metadata reads.